**Same short retention value, different behavior on two servers**

*Both of our self-hosted Claude Managed Agents servers have `risk_detection.retention_age` at `240h`. One refuses to start and the other runs fine. What's going on?*

Compare `risk_detection.serve` on the two servers. The shortest effective retention for risk detection reviews and past checks is `672h`, and `serve` decides how a shorter value is handled:

- With `serve: true` set by you, a `retention_age` under `672h` keeps the server from starting.
- With `serve` unset on a server that offers risk detection, the server uses `672h` in place of your value.

The running server isn't ignoring the setting. If it offers risk detection, it still deletes data on the `672h` age, and that deletion can't be undone. Raise the value to at least `672h` to get the other server started.